As a required beta header, `interleaved-thinking-2025-05-14` is tied to the Messages API and to just Claude Haiku 4.5 and Claude Opus 4.5, which also need the deprecated extended thinking. The header concerns interleaved thinking, Claude's reasoning between one tool call and the next. Claude Opus 5.5, Claude Sonnet 5, Claude Haiku 5.5 and the other models whose status for the feature is Available are absent from the header's model list.